**Amazon Bedrock URL for Claude token counting**

`https://bedrock-mantle.$AWS_REGION.api.aws/anthropic/v1/messages/count_tokens` is the address that counts tokens in a Claude message on Amazon Bedrock. It accepts a POST request and reports the token count of the Message without creating it. The `$AWS_REGION` part is a shell variable for the AWS region. The host name begins with `bedrock-mantle`, and the path places `/anthropic` ahead of `/v1/messages/count_tokens`, the path of the Claude API's beta token-counting method.

```text
POST https://bedrock-mantle.$AWS_REGION.api.aws/anthropic/v1/messages/count_tokens
```